**A large customer expects to run thousands of dollars a month through our live Linked billing app. Is there a ceiling on the cap they can choose?**

There's no practical maximum while the app is live, and the customer doesn't have to set a spend cap at all. The cap limits what your app can bill them each month. On the approval page, the amount field starts empty and **Continue without a limit** is available. A cap can also be removed later in the Claude Console. These options depend on live status: if a change you make is in review or not approved, the testing rules return, with a required cap of at most $50 USD for new links. Linked billing is part of Claude Platform OAuth, in beta.